**Starting a C++ project with the Zoom Video SDK for Windows. Which include files give me the function that creates the SDK object, the main interface and the delegate?**

Three core headers cover those, according to the Windows API reference in the partner-built Zoom plugin (anthropics/knowledge-work-plugins):

```cpp
#include "zoom_video_sdk_api.h"              // CreateZoomVideoSDKObj, DestroyZoomVideoSDKObj
#include "zoom_video_sdk_interface.h"        // IZoomVideoSDK
#include "zoom_video_sdk_delegate_interface.h" // IZoomVideoSDKDelegate
```

`zoom_video_sdk_api.h` declares both `CreateZoomVideoSDKObj` and `DestroyZoomVideoSDKObj`. Calling `CreateZoomVideoSDKObj()` returns an `IZoomVideoSDK*`, the singleton entry point to the SDK, and that `IZoomVideoSDK` type comes from `zoom_video_sdk_interface.h`. The delegate type, `IZoomVideoSDKDelegate`, has its own file, `zoom_video_sdk_delegate_interface.h`.